**`tokenService.fetchVideoToken` in the Zoom plugin's macOS example**

`tokenService.fetchVideoToken` is the first call in the Zoom plugin's Swift example of joining a Zoom Video SDK session on macOS. It receives the session name and the user name, is called with `try await`, and its result is stored in the constant `token`. The example makes this call before it initializes the SDK.

```swift
let token = try await tokenService.fetchVideoToken(sessionName: sessionName, userName: userName)

try videoSDK.initialize(with: initParams)
```